**Top-level `"decision": "block"` in an Elicitation hook**

`"decision": "block"`, printed at the top level of a Claude Code Elicitation hook's JSON output, declines an MCP server's request for user input. The server receives the same `decline` as it does for `"action": "decline"`. If the output also contains an `action`, the block overrides it. Claude Code ignored this top-level field for Elicitation hooks from v2.1.105 until the fix in v2.1.284.

```json
{"decision": "block"}
```